A setup checklist at a kitchen-appliance maker says to create "one key that can read Claude content," and assumes that the same key will later power a tool for clearing stale drafts.

Reading and removing are separate permissions in the Compliance API. The `read:compliance_user_data` scope covers retrieval only. All four content delete endpoints (Delete chat, Delete file, Delete project document and Delete project) require `delete:compliance_user_data`, which is granted separately when the Compliance Access Key is created in claude.ai.

The checklist should therefore state which scopes each key needs at creation time: read for the browsing tool, and the delete scope for the clearing tool. Those deletes are permanent and have no recovery window. Both scopes exist only on Compliance Access Keys (`sk-ant-api01-...`) for Claude Enterprise organizations; an Admin API key (`sk-ant-admin01-...`) receives 403 Forbidden on these endpoints.